`client.beta.messages.toolRunner({...})` in Claude's TypeScript SDK streams when its parameters include `stream: true`. The tool runner, a beta helper, runs your tools as Claude calls them and handles the request/response cycle. In streaming mode it yields a `BetaMessageStream` per turn, and `await messageStream.finalMessage()` resolves to the accumulated message for that turn. The `calculateSumTool` below is a tool defined with the SDK's helpers.

```typescript
const client = new Anthropic();
const runner = client.beta.messages.toolRunner({
  model: "claude-opus-5-6",
  max_tokens: 1024,
  messages: [{ role: "user", content: "Add 64 and 19." }],
  tools: [calculateSumTool],
  stream: true
});

for await (const messageStream of runner) {
  for await (const event of messageStream) {
    console.log(event);
  }
  console.log(await messageStream.finalMessage());
}
```